**Editing an API billing address directly in the Claude Console**

Typing in a billing address directly, rather than changing it through a payment method, is an option for Claude API customers who have a paid API contract. Such a customer opens the Claude Console and goes to Settings > Billing > Billing Addresses. The address chosen should represent the primary place of business receiving the product, because taxes are calculated from it.